On a Kubernetes cluster at a car-sharing service, the pods meant to link Claude to the fleet-status tools are up but never report as ready. The engineer has been guessing at causes by curling addresses from a debug pod.

A Helm install of an MCP tunnel in Claude Enterprise has a built-in diagnostic: the tunnel client's `doctor` command. The engineer picks a pod that isn't Ready, substitutes it for `<pod>`, runs the command, and fixes whichever check fails:

```bash
kubectl -n mcp-tunnel exec <pod> -c tunnel-client -- \
  /tunnel-client doctor --config /etc/tunnel-client/config/tunnel-client-config.yaml
```

The pod's status matters first. If it is anything other than `Running`, the problem is handled as a rollout that doesn't finish, starting from that status. An install with a different install name uses that name in place of `mcp-tunnel`, and a research preview tunnel needs release 3.0.0 or later.